Canva is one of the interactive connectors, tools opened and used inside a Claude conversation through MCP Apps, that Anthropic announced on January 26, 2026. With the Canva connector, a user creates a presentation outline and then customizes branding and design in real time. Anthropic describes the result as a client-ready deck.